# Worked example: an order inquiry on Google Cloud (Anthropic managed)

A support team reaches Claude Managed Agents (beta) through Google Cloud (Anthropic managed). A customer has asked where order #1234 is, and the team wants to open a session with that question already in it.

```bash
curl https://claude.googleapis.com/v1/projects/$ANTHROPIC_GOOGLE_CLOUD_PROJECT/locations/global/workspaces/$ANTHROPIC_GOOGLE_CLOUD_WORKSPACE_ID/invoke/v1/sessions \
    -H 'Content-Type: application/json' \
    -H 'anthropic-version: 2026-10-21' \
    -H 'anthropic-beta: managed-agents-2026-04-01' \
    -H "Authorization: Bearer $(gcloud auth application-default print-access-token)" \
    -d '{
          "agent": "agent_011CZkYpogX7uDKUyvBTophP",
          "environment_id": "env_011CZkZ9X2dpNyB7HsEFoRfW",
          "initial_events": [
            {
              "content": [
                {"text": "Where is my order #1234?", "type": "text"}
              ],
              "type": "user.message"
            }
          ],
          "title": "Order #1234 inquiry"
        }'
```

**The address.** This POST request goes to `claude.googleapis.com`. Its path lists the project, `locations/global` and the workspace, then `/invoke`, and finally the Create Session path `/v1/sessions`.

**The credential.** No Anthropic API key appears. The shell runs `gcloud auth application-default print-access-token`, and the Google Cloud access token it prints becomes the bearer value of the `Authorization` header.

**The fixed headers.** The content type is `application/json`, the API version is `2026-10-21`, and the beta value is `managed-agents-2026-04-01`. The corresponding call on Claude Platform on AWS sends the same three.

**The body.** Four fields describe the session. `agent` is given here as an ID string, which pins the agent's latest version for the session. `environment_id` points to the environment that defines the container configuration, and `title` is set to "Order #1234 inquiry". The customer's question goes in `initial_events`, an array that here holds one event of type `user.message`, whose `content` is a single `text` block. The first message is therefore part of the same request that creates the session.